**What the Claude API reports about each listed model**

For every model it lists, the Claude API gives a unique identifier (`id`), a name meant for people to read (`display_name`) and an object type fixed at `"model"` (`type`). It also reports dates in `created_at`, `deprecated_at` and `retires_at`, token limits in `max_input_tokens` and `max_tokens`, the stage in `lifecycle`, the model line in `line`, and feature support in `capabilities`, which can be null. These fields together form a ModelInfo object, and `GET /v1/models` (List Models) returns an array of them under `data`.